**Simplest way to enable caching across several clouds?**

*One codebase, multiple platforms. Fewest changes wins.*

Use automatic caching. Add a single `cache_control` field at the top level of the Claude Messages API request body and leave the content blocks untouched:

```json
{ "cache_control": { "type": "ephemeral" } }
```

The system places the cache breakpoint, which marks the end of the cached prefix, on the last cacheable block for you.

One platform needs its own code path. Automatic caching is available everywhere except Amazon Bedrock (`bedrock-runtime`), where the API returns a 400 error for a top-level `cache_control` field. For that target, use explicit cache breakpoints, meaning `cache_control` set directly on individual content blocks.